**Worked example: a raised goal that stays open in math-proof `siege`**

Suppose a hypothetical run of the `siege` skill from the math-proof Claude Code plugin. The judge sub-agent proves goal A, raises the goal to a more significant statement B, and the rounds end with B unproved. The ledger still holds the PROVED [GOAL] line for A in force. The final round R is at or past the ESC_ROUND setting, and the run is in the FULL tail.

*Main claim.* The newest [GOAL] line is not PROVED, so the DRAFT BRIEF makes A the main claim of `proof.md`. The same would follow if B were PROVED but lacked two certifying [AUDIT] lines and its written proof failed the judge's check. With several earlier proved goals, the latest would be chosen.

*Source of the argument.* The judge writes A's complete proof from the result files the ledger names. Suppose one is a `.partial.md` file. Such a file holds the unverified notes of an engine that was cut off and offers leads only, so the judge takes the text from the verify query files that carried it and whose answers certified it.

*Partial results.* Here the {PARTIALS} clause applies (in the SHORT tail, or with R < ESC_ROUND, it is empty). After theorem A, and before the statement of what remains open, the judge proves in full every PROVED special case, exact reformulation or reduction, and identification with a named known statement, most general first. Reductions are stated as theorems: 'the claim holds for all … provided …'. Because a referee assesses an unsettled goal by what it establishes, these results "are the document, not side notes".

*Labelling.* B appears as an attempted statement with whatever was established toward it, and the Status section says which claim is which.